# Troubleshooting: keyboard problems with Claude artifacts

These entries cover artifacts that open in the panel beside a Claude conversation. The comment entries apply to Claude Slides decks and Claude Design designs, which are offered on Free, Pro, Max, Ultra, Team, and Enterprise plans (on by default for Enterprise on October 15, 2026, and owners can turn them on sooner).

**My change to a posted comment wasn't saved when I pressed Return.**
An edit to an existing comment needs Cmd+Return on Mac or Ctrl+Enter on Windows. Return alone posts a new comment or a reply, but it doesn't save an edit.

**Tab never reaches the comment markers.**
A marker is the point on the artifact that stands for one comment, and it carries the author's name. Markers exist only while comment mode is on. Move to "Comment" in the panel's header, press Return (Enter on Windows) or Space, and then Tab through the artifact.

**I can't add a comment at all.**
Check your access level. View-only access doesn't allow adding comments.

**Escape doesn't get me out of the artifact's content.**
Normally Escape closes an open menu or pop-up, then steps outward until focus reaches the artifact panel, and one more press on the panel itself closes it. Legacy artifacts lack this route out of their content. You can recognize them by the controls at the top of the panel for viewing the code, copying the content, or downloading it.

**Tab jumps past a web page Claude wrote, and the arrow keys won't scroll it.**
This is a known limitation. It affects any web page artifact that contains no links or buttons.

**Tab skips buttons in Safari.**
Press Option+Tab instead.